# Flashcards: Agent SDK option on the front, Managed Agents form on the back

Each card names something from the Claude Agent SDK. The answer is its counterpart in Claude Managed Agents, a beta product (header `managed-agents-2026-04-01`). On Amazon Bedrock, some of these mappings don't apply as written.

**Card 1: `ClaudeAgentOptions(...)`, or `options` in TypeScript.**
One call to `client.beta.agents.create(...)` in Python, `POST /v1/agents` over HTTP, or `ant beta:agents create` at the command line. The SDK object is built again for each run, whereas the server keeps the agent and versions it.

**Card 2: shipping a configuration change.**
Any update that alters the agent creates a new server-side version. A session pinned to a chosen version lets you promote a change or roll it back with no deploy.

**Card 3: `async with ClaudeSDKClient(...)` or `query(...)`.**
`client.beta.sessions.create(...)`, also reachable as `POST /v1/sessions` or `ant beta:sessions create`. The question for the agent follows as an event:

```python
client.beta.sessions.events.send(
    session.id,
    events=[{
        "type": "user.message",
        "content": [{"type": "text", "text": "What's the weather in Tokyo?"}],
    }],
)
```

**Card 4: `mcp_servers` (TypeScript: `mcpServers`).**
Two places instead of one. The MCP servers are declared on the agent, and their credentials come from a vault on the session.

**Card 5: `permission_mode` and `can_use_tool` (TypeScript: `permissionMode`, `canUseTool`).**
A `permission_policy` for each tool, valued `always_allow`, `always_ask` or `auto`. Java and PHP spell it `permissionPolicy`; C# and Go spell it `PermissionPolicy`.

**Card 6: a call is paused for approval.**
Your client sends a `user.tool_confirmation` event.